**The Anthropic Python SDK versus raw HTTP for polling**

The Anthropic Python SDK is the preferred tool for polling Claude Managed Agents session events, ahead of raw calls made with the `requests` or `httpx` libraries. Its beta method `client.beta.sessions.events.list(session_id=session.id)` returns the events. A hand-rolled loop comes with a known trap: `timeout=(5, 60)` and `httpx.Timeout(120)` are per-chunk read timeouts, so they do not cap how long a call lasts in total.